History edit is how a change to a remote MCP server's tools is counted on Claude Opus 5.6, Claude Sonnet 5.6, Claude Fable 5.2 and Claude Mythos 5.2 when a conversation uses the Claude API's MCP connector (beta), the feature that lets Claude call those tools from the Messages API. The next request in the conversation can then return a 400. Multi-turn code should guard against this by pinning the tool list; beta `mcp-client-2026-09-15` serves that purpose on the Claude API and Claude Models on Google Cloud (Anthropic managed).